**Tightening session revocation in Claude apps gateway**

For tighter revocation of Claude apps gateway sessions, shorten the session lifetime toward one hour. The example deployment on AWS (a sample to adapt, not a supported production setup) starts from eight hours. The key that controls the lifetime is `ttl_hours`, and it sits beside `jwt_secret` in the `session` block of `gateway.yaml`. A one-hour lifetime is written like this:

```yaml
session:
  jwt_secret: ${GATEWAY_JWT_SECRET}
  ttl_hours: 1
```